**Q: I need to add a feature to code I don't know, then update one pattern in several files. How can Claude Code subagents help?**

Anthropic's April 7, 2026 Claude Code subagents guide has a pattern for each half. "Research before implementing" means delegating exploration of the unfamiliar code to a subagent, an isolated Claude instance with its own context window, before any changes begin. A synthesized summary comes back in place of twenty files of raw context, so the implementation discussion starts out informed. "Parallel modifications" covers the repeated update: each subagent handles its own file, free of context from the others that could create confusion or inconsistency. According to the guide, three subagents working in parallel complete in roughly the time one would take.